# Troubleshooting Claude Cowork sessions

**The message box has no "Cowork" option.**
When neither "Chat" nor "Cowork" appears, you have the new Claude experience, in which every conversation can take on a Cowork task. Describe the task, review Claude's approach, and let it run. With the earlier layout, you open Claude at claude.ai, in the Claude Desktop app, or in the Claude mobile app and select "Cowork" before describing the task.

**I closed my laptop in the middle of a task.**
The work continues. Cowork tasks run in an isolated environment on Anthropic's servers, and sessions and files are saved to your Claude account. You can open the same session from any surface to see where it stands.

**The session is running, but Claude can't reach a file on my computer.**
A cloud session reaches your machine only through the Claude Desktop app on it. Sessions keep running when that app is closed or the computer sleeps, but local file access, browser use, and computer use need the Claude Desktop app for macOS or Windows open and connected. Keep it open for tasks that use those capabilities.

**"Automatically approve" is missing from the mode selector.**
On Team and Enterprise plans, the admin decides whether this mode (also called Auto) is available and whether new tasks start in it. Once it is turned off, it no longer appears.

**Claude asks about a connector tool that I set to "Always allow."**
Team and Enterprise organizations may require per-task approval for write-capable connector tools. In that case, your "Always allow" preference may not apply.